**Q: Each request, I regenerate the "steps remaining" reminder from a counter and swap it into its old slot. Only the number changes. Harmless?**

It's an edit. On Claude API models with preserved thinking (Claude Fable 5.2, Opus 5.5+, Sonnet 5.5+ and others), each `thinking` block is checked against the messages that came before it. Rewording a reminder already sent, rebuilding it from current state, or deleting it invalidates the thinking after that point, so the reasoning is dropped or the request fails. Append a fresh reminder with the new number and keep the old text as sent (on Sonnet 5.5, not after every tool result).

Every mid-conversation `role: "system"` message follows the same rule: persist it with the transcript and replay it, including in sub-agent transcripts.